A claims operations supervisor needs every approval to arrive with an identifier his team can process and dates showing when it applies. He asks whether approvals drafted with Claude could come through without them.

The Prior Authorization Review skill, in Anthropic's anthropics/healthcare GitHub repository, gives Claude instructions against that. Its Decision & Notification subskill says to use unique authorization numbers in the proper format for claims processing, never fake or improper formats. It also says not to approve a request without an authorization number and validity dates.

The decision record, `waypoints/decision.json`, shows the shape of these fields:

```json
"auth_number": "PA-YYYYMMDD-XXXXX" or null,
"valid_from": "YYYY-MM-DD" or null,
"valid_through": "YYYY-MM-DD" or null,
```

The template allows null values, but under the subskill's rule an approval must have the number and dates filled in, which is what the supervisor can check for.